**Building a session picker, cleanup job or transcript viewer**

A picker that lets someone choose a past conversation, logic that cleans up sessions, or a viewer that displays a transcript all depend on knowing which sessions exist on disk or what messages they contain. Both language versions of the Claude Agent SDK supply functions for that. Python code calls `list_sessions()` to enumerate sessions and `get_session_messages()` to read one's messages, while TypeScript code uses `listSessions()` and `getSessionMessages()`.